Priya runs engineering for a furniture retailer and wants her existing inventory and order systems to feed a chat assistant. She needs to know which piece of code to write and where its rules are set down.

In Anthropic's GitHub repository anthropics/commerce-agents (Claude Commerce Agents), that piece is a backend class. `StorefrontBackend` and `MerchantBackend` translate a business's systems into the records that the agents read. The repository has two agents: a shopping agent that a business embeds in its app for customers, and a merchant agent that staff use to run the back office. For the exact contract, Priya reads the method docstrings in each role's `backend.py` and `types.py`. To watch the whole mapping at work, she can study the retail and telecom examples, which show all of it running.